**`claude-haiku-4-5-20251001`: one replacement for two retired families**

`claude-haiku-4-5-20251001` is Anthropic's recommended replacement for seven retired Claude models at once. It covers the whole Claude 1 line, `claude-1.0` through `claude-1.3`, and the whole Claude Instant line, `claude-instant-1.0` through `claude-instant-1.2`. All seven were retired on November 6, 2024, on Anthropic-operated platforms, and Claude API requests to them fail. The recommendation does not vary by family or by version number.